A speech therapy practice app is moving to Google Cloud, and its migration spreadsheet has a column headed "comes along automatically." The developer ticked it for a limited preview feature and for the healthcare configuration, since the company's existing Anthropic organization has both.

Both ticks are wrong. Setting up Claude Models on Google Cloud (Anthropic managed), the Claude API run by Anthropic and reached through a Google Cloud project, creates a new Anthropic organization for that project. It is separate from any organization the company already has. Some beta features are open only to selected organizations, and the new organization needs its own access to each of them. HIPAA readiness doesn't carry over from another Anthropic organization either, so it has to be enabled again in the new one. That step is permanent: once HIPAA readiness is on, an administrator can't disable it.